Sessions, the conversations that the Python Claude Agent SDK writes to disk so they can be resumed, need a lasting place to live when the agent runs on Modal. The Claude Cookbook recipe "Hosting your agent" repeats the `CLAUDE_CONFIG_DIR` trick from its Docker tier and mounts a `modal.Volume` at `/data`. That approach has a limit: concurrent writes from many sandboxes can surface commit-semantics problems in the Volume. The suggested replacement, also used by the recipe's Kubernetes tier and by production deployments, is a SessionStore, which mirrors transcripts to shared storage.